Defense in depth is the recommended posture for Workload Identity Federation, which authenticates workloads to the Claude API with short-lived tokens. Those tokens limit the harm from a leak, yet federation alone is not a complete security solution. The authentication can be no stronger than the upstream identity provider that signs the workload's JWT. Combine federation with controls that your provider already supports: workload identity binding, conditional access and audit logging.